**Q: Is there a way to cap how much content ends up in each span sent to my collector?**

Yes. The `anthropic_telemetry_destination` resource in the Anthropic Terraform provider has `traces.max_content_bytes`, the most bytes of content that one exported span can contain. Valid values run from 1 up to the API's maximum. A `null` value sets no bound of your own, so only the API's maximum applies, and leaving the setting out on create works the same way. If you pick a number above the maximum, the error you get states what the maximum is.

```terraform
resource "anthropic_telemetry_destination" "example_telemetry_destination" {
  endpoint_url = "https://gateway.example.com"
  workspaces   = { all = {} }
  traces = {
    content_mode      = "content"
    max_content_bytes = 1000
  }
}
```